After an admin changed one workspace setting, two things broke at a grant-writing service. Its research assistant, built on Claude Managed Agents, stopped taking messages in the middle of a project, and the weekly batch of funder summaries was turned away.

The setting was Enterprise Frontier Safeguards (EFS). A Claude Platform workspace with EFS on refuses some features. New Claude Managed Agents sessions are refused, and existing sessions stop accepting new messages. Batches depend on the organization: with Legacy Zero Data Retention (ZDR), the workspace refuses new batches. Without it, Anthropic stores batch prompts and responses outside the company's bucket.

These are expected effects of EFS and apply to new and existing workspaces alike. Before turning EFS on, a team should list which workloads in the workspace use Managed Agents or batches, and check whether the organization has Legacy ZDR.